**Q: Our codebase already uses the OpenAI SDK everywhere. Can we try Claude through it, and does that count as a full Claude client?**

You can reach Claude that way: OpenAI SDK compatibility lets you use Claude through the OpenAI SDK surface. It is not a general-purpose Messages API client, though. It belongs to Anthropic's libraries and integrations, which are packages and compatibility layers that expose Claude through another framework's API surface rather than the Messages API directly. The Apple Foundation Models integration, a Swift package for Apple's `LanguageModelSession` API, is in the same category. When you want a general-purpose Messages API client, use one of Anthropic's client SDKs, available for Python, TypeScript, C#, Go, Java, PHP, Ruby, and Rust (beta).